A fleet-maintenance assistant is moving from Microsoft Foundry to Claude Models on Google Cloud (Google managed). Its retry logic relies on a refusal token to avoid paying twice for cached repair manuals, and the engineer wants to know whether that survives the move.

It does. Fallback credit, enabled with the `fallback-credit-2026-07-01` beta, is offered in beta on Microsoft Foundry, on both the Google managed and Anthropic managed versions of Claude Models on Google Cloud, on Amazon Bedrock including bedrock-runtime, on Claude Platform on AWS, and on the Claude API.

One detail applies at the destination. The Google managed offering has no workspaces, and neither does Amazon Bedrock, so on those platforms the token is bound to the caller identity. The engineer should send the retry under the same identity that received the refusal.